**Design note: one catalog entry for Claude Fable 5.1 and Claude Mythos 5.1**

*Context.* Our internal model catalog gives engineers a short entry for each Claude model, with links for safety information and cost. Claude Fable 5.1 and Claude Mythos 5.1 raise the question of whether to keep one entry or two.

*Decision.* We keep one entry with two access notes. Claude Mythos 5.1 shares the specifications and pricing of Claude Fable 5.1, including a 1M-token context window and 128K tokens of maximum output. It differs in who can use it: only organizations verified through Anthropic's verification programs.

*Safety field.* The entry stores a single link, https://www.anthropic.com/claude-fable-5-1-mythos-5-1-system-card, because the two models share one system card. That card is where Anthropic describes its safety evaluations and its deployment decisions for both Claude Fable 5.1 and Claude Mythos 5.1. We link to it and label the field with both model names, so that an engineer looking up either model lands on the right record.

*Cost field.* The entry shows the base rates, $10 per million input tokens and $50 per million output tokens, and links to the Claude Platform Pricing page, https://platform.claude.com/docs/en/about-claude/pricing, for everything else. That page is the full price list, and it includes the discounts for batch requests and the rates for prompt caching.

*Rejected alternative.* We considered a catalog-wide footnote giving one cache read percentage. No single figure works: cache reads cost 2.5% of the base input price on Claude Fable 5.1 and Claude Mythos 5.1, 5% on Claude Opus 5.6 and Claude Sonnet 5.6, and 10% on models without a listed exception. Each entry therefore links to the Pricing page for this rate.